**Leaving the filtering to later review stages**

Some code-review pipelines verify findings, remove duplicates, or rank issues after the model has produced them. In that design, the earlier step needs to supply the candidates, yet Claude Sonnet 5 might leave out findings it considers below a bar stated in the prompt. The fix is an explicit statement of role. When any such downstream stage exists, write into the prompt that Claude Sonnet 5 is responsible for coverage at the finding stage and that filtering is not its task there.